Back from a week at a trade show, the owner of a furniture workshop wants to know where things stand and types a single line asking to be brought up to date. Anthropic's small-business plugin covers this request with its business-pulse skill, which assembles a business briefing called the pulse. The skill tells Claude to dispatch all its tool calls immediately and in parallel, then present the pulse in one response:

```
Owner: "catch me up on the business"
Claude: [immediately dispatches all parallel tool calls]
        → presents pulse in one response
```

Claude does not pause to ask whether it should check QuickBooks or look at the HubSpot pipeline. The owner's request already implies approval for the data pull, and such questions would cost extra round trips before anything useful is delivered.